The merger-model skill in Anthropic's anthropics/financial-services repository devotes Step 2 to purchase price analysis, laid out as a table. Its first rows are the offer price per share and the premium to the current price, which lead to equity value. Net debt assumed is then added to reach enterprise value (EV). The last two rows show the valuation multiples that the price implies: EV/EBITDA and P/E.